**Which plans include Claude Code, and how do I sign in?**

Claude Code is available through a Claude Pro, Max, or Ultra plan, through a Team or Enterprise plan, or through a Claude Console account. Getting started takes two steps: download Claude Code, then sign in with the credentials that match your route. Someone on one of the plans signs in with Claude credentials, and someone using a Console account signs in with Console credentials. The route matters for billing, because Claude Code used with a Claude Console account consumes API tokens at standard API pricing.